Unsure which project gcloud is pointed at? Check that first when you set up local development against Claude Models on Google Cloud (Anthropic managed):

```bash
gcloud config get-value project
```

Next, your own Google account needs the `roles/claude.user` role on the project. Only someone permitted to change the project's IAM policy can make this grant. With your real project ID and email address in place of the placeholders, the command is `gcloud projects add-iam-policy-binding`:

```bash
gcloud projects add-iam-policy-binding my-project-id \
  --member="user:you@example.com" \
  --role="roles/claude.user"
```